**Troubleshooting: follow-up questions with `send_query` in the Claude Cookbook's observability agent**

These entries apply to the Observability Agent notebook in the Claude Cookbook (published September 12, 2025), which builds a GitHub monitoring agent in Python on the `claude_agent_sdk` package.

**"I tried to import `send_query` from `claude_agent_sdk`."**

The function is the cookbook's own reusable wrapper around the observability pattern, so it comes from the cookbook's module:

```python
from observability_agent.agent import send_query
```

That module belongs to the `observability_agent/` directory, which holds the complete implementation of this agent. The other two agents of the tutorial series have their complete code in `research_agent/` and `chief_of_staff_agent/`. All three are meant as inspiration for integrations into production systems.

**"My second question refers to the first answer. How do I link the two?"**

Check whether the follow-up call includes `continue_conversation=True`. That argument tells `send_query` to carry on the previous conversation. The opening call does not need it, and the follow-up passes it:

```python
result1 = await send_query("What's the current CI status for facebook/react?")

result2 = await send_query(
    "Are there any flaky tests in the recent failures? You can only make one tool call.",
    continue_conversation=True,
)
```

Here the phrase "the recent failures" points back to the CI status question about facebook/react, which lets the engineer go from overall status to flaky tests without naming the repository again.

**"Do I have to print progress or render the answer myself?"**

No. The wrapper calls `reset_activity_context()` at the start of each query, uses `print_activity()` for real-time feedback during execution, and renders the final result with `display_agent_response()`, which its `display_result` parameter controls.